Here is what the Admin API sends back after inviting someone to a Claude Enterprise organization:

```json
{
  "type": "invite",
  "id": "invite_01QrStUvWxYzAbCdEfGhIj",
  "email": "newhire@example.com",
  "role": "managed",
  "invited_at": "2026-07-06T16:20:11Z",
  "expires_at": "2026-07-27T16:20:11Z",
  "accepted_at": null,
  "status": "pending",
  "rbac_group_ids": ["rbac_group_01UvWxYzAbCdEfGhIjKlMn"]
}
```

A new invite is `pending` and its `accepted_at` is null, and the ID carries the `invite_` prefix. With `client = anthropic.Anthropic()` in the Python SDK, and a key scoped for `write:members` and `write:rbac_groups`, the call that produces this object is:

```python
invite = client.organization.invites.create(
    email="newhire@example.com",
    role="managed",
    rbac_group_ids=["rbac_group_01UvWxYzAbCdEfGhIjKlMn"],
)
```